After finishing account creation for a note-taking connector, a developer adds it from its listing in Claude as a test. The prompt to continue with a Claude account never appears, and he starts searching his code for a bug.

The cause may lie elsewhere. In Sign in with Claude, a beta feature of Claude Platform, the **Continue with Claude** dialog box is off for a connector's listing until the developer asks Anthropic to turn it on. His first step is to make that request.

Even with the dialog box on, some people never see it. Members of Claude Enterprise organizations are one example, and people on the Claude mobile apps are another. If he tests as an Enterprise member or from a mobile app, the missing dialog box is expected.